A developer runs a help-desk chat widget for a software company. After every deploy, the first customer of the morning waits noticeably longer for the reply to begin than later customers do, because the long system prompt is being processed from scratch.

Cache pre-warming on the Claude Messages API addresses this. Prompt caching lets the API resume from a stored prompt prefix, and pre-warming loads that prefix before any user triggers a real request. The usual pattern has two steps in a fixed order. First, make a pre-warm request when the application starts, or on a scheduled interval: a request with `max_tokens: 0` and a `cache_control` breakpoint on the shared system prompt. Second, send real user requests after the pre-warm completes. By the time the first customer types a question, the system-prompt prefix is already cached, which can lower time-to-first-token. The cache lifetime still applies to the warmed entry.